Priya runs the load balancer in front of her company's MCP servers. She wants to route tool calls by region and tenant with simple string rules, and she worries that every header value will need decoding first.

The design in SEP-2243 (an MCP proposal for the Streamable HTTP transport, created 2026-02-04, now Final) fits her goal. Each mirrored tool parameter has one header name, `Mcp-Param-{Name}`. Plain ASCII values such as region names and tenant IDs stay human-readable, so intermediaries route on them without decoding. Only unsafe values are Base64-encoded and wrapped as `=?base64?...?=`, an approach called sentinel wrapping.

There are two costs. Every reader must check for the prefix, and the wrapper could theoretically collide with a literal value, a risk that the SEP judged negligible. The SEP is a historical record, and the current MCP specification holds the authoritative requirements.